Workload Identity Federation (WIF) from Google Cloud, which exchanges a Google identity token for a short-lived Claude API access token, has prerequisites on both sides. In Google Cloud, the workload must have a user-managed Google service account attached; the Compute Engine default service account does not meet this requirement. In the Claude Console, the person doing the setup needs permission to create service accounts, federation issuers, and federation rules for the Anthropic organization.